The Brevo plugin for Claude, which connects a Brevo account to Claude, provides eight tools whose names concern contacts and audiences. Its Claude marketplace listing says the plugin lets users look up contacts and explore audience segments in plain language, and it names these tools among its 21:

```
contacts_get_contacts
contacts_get_contact_info
contacts_get_contact_stats
attributes_get_attributes
lists_get_lists
lists_get_list
contact_import_export_get_contacts_from_list
segments_get_segments
```